**Commit guidance that outlives a custom prompt**

Olu wrote every word of the `systemPrompt` for his Claude Agent SDK agent, including his open-source project's own procedure for commits and pull requests. When he inspected a logged request, he found a second set of commit directions that he had never written.

Those are Claude Code's built-in commit and pull request instructions. They are part of the Bash tool's description, so they reach Claude even when the system prompt is a custom string. Olu can keep them out in either of two ways: set `includeGitInstructions` to `false` through the `settings` option, or set `CLAUDE_CODE_DISABLE_GIT_INSTRUCTIONS=1` through the `env` option. Either switch also turns off the git status snapshot. The `Co-Authored-By` trailer is controlled separately, by the `attribution` setting.

```typescript
settings: { includeGitInstructions: false }
```